**Q: I've run cluster analyses for years, and the tedious parts are environment setup, job scripts and reloading data. How much of that does Claude Science take on?**

It covers all three. Claude Science builds and manages the environments that each analysis needs, whether on your laptop, a Linux box or an HPC login node. It writes batch scripts, then submits and manages the jobs on your own machine or on a remote compute cluster. As for reloading, variables, dataframes and loaded models stay in memory across the whole analysis, which Anthropic says keeps iteration fast.